Route handlers in the Zoom plugin's Server-to-Server OAuth Redis example never build their own authorization header. They pass a ready-made config object to axios:

```javascript
const response = await axios.get(
  `${ZOOM_API_BASE}/users`,
  req.headerConfig // Token from middleware
);
```

Here `ZOOM_API_BASE` is `https://api.zoom.us/v2`. The object contains `headers` with `Authorization` set to `Bearer` plus the token, and it is attached to the request just before `next()` is called by the `tokenCheck` middleware.